**Engineer's log: the day before round 1**

*An illustrative log from preparing a Claude-powered summarizer for `/claude-api hillclimb`, the flow that improves an app in rounds against a fixed eval.*

**Morning.** I checked whether we have what the flow calls a runnable eval. The bar is a command-line script that exercises the summarizer on a fixed prompt set and prints a score. Ours qualifies. I noted the command and asked the maintainer where per-case results are written, since the flow needs both.

**Late morning.** I wanted to see the shape of the output. A recent results file would have served, but none was handy, so I ran the eval once. That run also confirmed that the script works.

**After lunch.** The maintainer mentioned that the runner retries failed cases. I opened two follow-ups. One is to find out which attempt supplies the grade, transcript and `usage` (token counts) stored for a case. The other is to confirm that retried attempts appear in our cost accounting, because they must not be silently absorbed.

**Afternoon.** A teammate asked whether round 1 could start tonight. It cannot. Step 0.5 of the flow, "Prove the eval can be climbed", lists checks that must pass before the first round, and each one covers a measurement failure that has silently wrecked a run. They include showing that the eval can detect the improvement we want, probing that any mechanism the score depends on is really wired, recomputing the headline number from raw per-case results, and spot-checking the grading on baseline failures. Those are tomorrow's work.